A furniture workshop's order-tracking agent should open tasks in Linear, and its developer has finished an OAuth sign-in that produced an access token and a refresh token. What remains is handing them to the agent.

In Claude Managed Agents, a vault credential is the only way to authenticate an MCP (Model Context Protocol) server. The agent definition declares the server and has no auth field:

```json
{
  "mcp_servers": [
    { "type": "url", "name": "linear", "url": "https://mcp.linear.app/mcp" }
  ],
  "tools": [
    { "type": "mcp_toolset", "mcp_server_name": "linear" }
  ]
}
```

Store the tokens as an `mcp_oauth` credential whose `mcp_server_url` is that same URL, then pass the vault in `vault_ids` at session creation. The token is injected automatically when the agent connects, and `mcp_oauth` tokens are auto-refreshed through the standard OAuth 2.0 `refresh_token` grant. The other MCP credential type, `static_bearer`, is matched and injected in the same way.